`too_many_connector_requests` is an HTTP 400 error from the Claude platform's beta Connector Requests API. It means there are more connector requests than the endpoint can read in one call, and retrying will not help. The error message states which filter, if any, narrows the call. The `details` object has the type `BetaTooManyConnectorRequestsErrorDetails`, with this field:

```
error_code: "too_many_connector_requests"
```